# Exercise: predict the fate of six settings in a menu-reading request

A developer wants dish names and prices pulled from restaurant menus. The request goes to Claude Sonnet 4.6 (`claude-sonnet-4-6`) through Anthropic's OpenAI SDK compatibility layer, the Chat Completions interface to the Claude API. Decide what the layer does with each setting before you read the answers.

1. `response_format` is set to `json_object`.
2. After a fix, `response_format.json_schema.description` says "One entry per dish."
3. The `user` message has an `image_url` part with a `url` and a `detail` value.
4. A second menu is attached as a `file` part.
5. `n` is 2, to get a backup reading.
6. `temperature` is 1.3, and `top_p` is set too.

## Answers

1. **400 error.** `json_object` and `text` are both refused. Only `json_schema` with `strict: true` is accepted, and the schema is subject to the JSON Schema limitations of structured outputs.
2. **Ignored.** Move the sentence into a `description` inside `schema`.
3. **Partly used.** The `url` is fully supported, while `detail` is ignored.
4. **400 error.** `file` parts are unsupported, and `input_audio` parts fail the same way. PDF processing belongs to the native Claude API.
5. **400 error.** `n` has one legal value, 1. A backup reading takes a second request.
6. **400 error, because of the pairing.** Sent alone, 1.3 would be capped at 1, since the range is 0 to 1 inclusive. Sent alone, `top_p` would pass through to the model. Claude 4.7 and later models and Claude Mythos Preview add a further rule and reject any `temperature` below 1.